**Multi-shot prompting**

Multi-shot prompting is the practice of giving Claude multiple examples within one prompt, where each example pairs a sample input with its ideal output. It suits tricky scenarios. Sarcasm in sentiment analysis is a typical case: when a prompt asks Claude to label tweets as positive or negative, several examples can cover the tweets whose surface wording points the wrong way.